**Sending a message in Claude Code without losing after-tool hooks**

Suppose Claude Code is in the middle of a tool call, you want to say something, and the hooks that follow the tool must still run. Two keys are meant for this: `Enter` and `Ctrl+Enter`. A message queued with `Enter` leaves the turn uninterrupted, which means `PostToolUse` hooks are governed by their normal `timeout` setting. The key to avoid is `Esc`, because it cancels those `PostToolUse` hooks immediately.